**Surfacing stalled threads every week**

Open threads pile up in a Slack channel, and some stop moving. To see them regularly, schedule a weekly digest with Claude Tag, for instance every Friday at 3pm Pacific, covering what closed, what remains open and what has stalled. Define "stalled" with a specific number, like five days with no movement, so the digest brings those items up unprompted. Also tell `@Claude` to skip anything carrying a ✅ reaction; after that, adding ✅ to finished work removes it from the summary.